The team behind a hotel chain's maintenance-ticket system lets staff query tickets from claude.ai through a Claude Enterprise MCP tunnel. Their draft plan puts the tunnel stack on two clusters, each installed with a setup token. The runbook author reaches the chapter on swapping an old signing authority for a new one and asks where the new one would go.

Under that plan there is no free place for it. Each install with a setup token adds a certificate authority (CA), and a tunnel holds at most two. Two such installs fill both slots, which leaves no room for a CA replacement. Revoking a CA that is in use is a costly way to free a slot, because requests fail immediately on any install that still uses it. The team revises the plan to share their own CA between both clusters.